**Missing or partial JSON in a Claude API structured outputs response**

JSON can be absent or unfinished even when a request to the Claude API sent a schema in `output_config.format` (structured outputs). That possibility exists whenever the response stopped for a reason other than the end of the turn, for example `max_tokens`. In the normal case, the JSON is located in the final `text` block of the response's `content`. Before parsing that block, confirm that the response has this field value, a `stop_reason` of `end_turn`:

```json
{ "stop_reason": "end_turn" }
```